The `morning-note` command, found in the equity-research plugin of anthropics/financial-services, gives Claude a single instruction:

```
Load the `morning-note` skill and draft a concise morning note covering overnight developments, earnings reactions, and trade ideas across the coverage universe.
```

Claude is therefore told to load the skill that shares the command's name and then write a short note on those three topics. According to the repository's README, output of this kind is draft analyst work product for review by a qualified professional. The README also states that the agents do not make investment recommendations and that every output is staged for human sign-off.